After years of projects, a consultancy's list of Claude keys is cluttered with old entries. The engineering manager currently downloads everything and deletes rows by hand to see only the keys marked as active.

The Claude API's List API Keys endpoint (`GET /v1/organizations/api_keys`, a beta organization endpoint) can do that filtering itself. Its optional `status` query parameter filters by API key status and takes one of four values: `"active"`, `"archived"`, `"expired"` or `"inactive"`.

```bash
curl -G https://api.anthropic.com/v1/organizations/api_keys \
    -d 'status=active' \
    -H 'anthropic-version: 2026-10-21' \
    -H "Authorization: Bearer $ANTHROPIC_API_KEY"
```

Because `status` is a single value rather than an array, he changes it to `expired` or `archived` in a separate request when he wants to look at those groups.